**Briefing: the Pyvar Derivatives plugin**

Pyvar Derivatives is a plugin in the Claude marketplace on claude.com, listed at `claude.com/marketplace/plugins/pyvar-derivatives` with an "Add to Claude" button. Its subject is the pricing of derivatives, which are financial contracts whose value depends on an underlying asset or rate.

*What it contains.* The listing shows one component under "What's included": a skill named `pyvar-derivatives`. That skill runs pyvar's 62 derivatives-pricing functions on the live pyvar.com API.

*What it covers.* The plugin's one-line summary reads "62 functions: BS/Heston/SABR/Dupire/LSM, exotic options, bonds, IRS/CDS, FX". BS stands for Black-Scholes. In standard finance usage, IRS is an interest rate swap, CDS is a credit default swap, FX is foreign exchange, and LSM is least-squares Monte Carlo.

*How the skill describes its functions.* According to the marketplace listing, the skill's pricing functions include these groups:

- Black-Scholes and tree options
- Heston, SABR, Dupire and rough-vol (rough volatility) models
- exotic Monte Carlo options, where Monte Carlo refers to pricing by random simulation
- bonds and duration, the measure of how sensitive a bond's price is to interest rates
- yield curve functions

The count of 62 appears in both the plugin's summary and the skill's description, and it refers in each place to the set of functions that pyvar provides.